**Before I write a parser: what fields come back when I retrieve a memory?**

The example 200 response for the Claude API's beta Retrieve a Memory endpoint shows ten fields, with placeholder values:

```json
{
  "id": "id",
  "content_sha256": "content_sha256",
  "content_size_bytes": 0,
  "created_at": "2019-12-27T18:11:19.117Z",
  "memory_store_id": "memory_store_id",
  "memory_version_id": "memory_version_id",
  "path": "path",
  "type": "memory",
  "updated_at": "2019-12-27T18:11:19.117Z",
  "content": "content"
}
```

This is a `BetaManagedAgentsMemory` object, and its `type` is `"memory"`. Have your parser accept `null` for `content`, which is what you get when the request uses `view=basic`. The `content_sha256` and `content_size_bytes` fields are always set, so those two need no such handling.